The interview in `/scaffold-commerce-agent` (commerce-builder plugin, anthropics/commerce-agents) has twelve questions, and the command tells Claude to put all of them in a single message. Claude prefills answers from the arguments typed with the command and from the repo, and says what it inferred. When the user skips a question, its default applies, and that default is listed as an assumption when the plan is played back. One thing comes before the rest: if the arguments leave the role open (shopping, merchant, or both), the command asks for it first.